A video game localization firm logs the side effects of each cleanup in its Claude Enterprise organization. The developer intends to parse the response from removing a project to learn which conversations were touched, and to check only conversations filed under that project.

Both ideas fail for a project in the new projects experience. The Compliance API's Delete project endpoint can affect two kinds of chats: chats of a classic project that was upgraded, and chats opened from a Cowork session. Those chats can sit in any project or in none, and the delete response does not name them.

The work has to happen before the delete. Calling List chats with the project owner's ID in `user_ids[]` and no `project_ids[]` finds the owner's chats wherever they are filed, and the developer can export whichever ones the firm must keep.